**`claude-opus-5-5-fast`: deployment, settings entry, agent model**

`claude-opus-5-5-fast` is a separate model through which self-hosted Claude Managed Agents runs Claude Opus 5.5 in fast mode on the `foundry` provider. Each request to it is fast and costs more than the standard price. First deploy it in Microsoft Foundry under exactly that name. Next, put its ID in the server's YAML settings file and apply the change:

```yaml
models:
  settings:
    claude-opus-5-5-fast: {}
```

Finally, set each agent's model to `claude-opus-5-5-fast`, leaving out `speed` (`Speed` in C# and Go).